**Mixing IDs from two Bundles in one Claude Tag path**

Combining one Bundle's `{bundle_id}` with a valid ID taken from a different Bundle leads to `404` in the beta, Claude Enterprise-only Claude Tag API. This holds for a credential or a domain entry that the path's Bundle doesn't hold, and for a Bundle target belonging to the other Bundle. If the pairing is right and a target still isn't found, two explanations remain: it was detached, or its Slack channel or workspace is no longer set up in Claude Tag.